**A platform with only non-promptable offerings**

If an account team confirms that a platform offering Claude to its own customers has nothing but non-promptable offerings, those offerings need no new terms for Claude Opus 5.6 under legacy zero data retention (Legacy ZDR). A platform whose previously signed terms cover the model is likewise spared. In either situation the platform still asks its account team to confirm eligibility. Any other platform needs that confirmation and must also accept the Platform Zero Data Retention terms.